**I'm new to this. If I pick the Blender plugin in the Claude marketplace, that's all I need, right? Nothing extra to set up?**

No, there is one more piece. An add-on is required to use the Blender MCP Server, the server behind the plugin's natural language interface with Blender's Python API. The Claude marketplace listing for Blender states this requirement directly and asks users to follow the instructions at https://lab.blender.org/mcp-server/#addon. The listing's "Add to Claude" link is therefore not the whole setup: you also need the add-on, and that page on lab.blender.org is where the listing sends you for the steps.